Keeping a client secret from being forwarded elsewhere is a concern whenever a Rust application trades it for an access token. With the Anthropic Rust SDK (beta), that trade can happen inside the async function passed to `credentials()`, using the `oauth2` crate: call `oauth.exchange_client_credentials()`, then `request_async(&http)` on the result. The protection lies in how the `http` client is built:

```rust
// Don't send the client secret on to another address
let http = reqwest::Client::builder()
    .redirect(redirect::Policy::none())
    .build()?;
```

The setting that does it is `.redirect(redirect::Policy::none())`.